A startup's engineering lead has been copying token counts from the console into a notepad after each of three document-generation calls, then adding them up. She wants one running total for the whole job.

The Claude Cookbook notebook "Claude Skills for financial applications" (October 15, 2025; Python, Anthropic SDK 2.0.0 or later) shows how to track usage across a multi-step Claude Skills pipeline. It creates a counter before the first step and adds each response's input and output tokens after every call. It also passes `show_token_usage=False` to `create_skills_message`, the notebook's own helper for generating a document.

```python
pipeline_tokens = {"input": 0, "output": 0}

excel_response, excel_results = create_skills_message(
    client,
    excel_pipeline_prompt,
    [{"type": "anthropic", "skill_id": "xlsx", "version": "latest"}],
    prefix="pipeline_1_metrics_",
    show_token_usage=False,
)
pipeline_tokens["input"] += excel_response.usage.input_tokens
pipeline_tokens["output"] += excel_response.usage.output_tokens
```

She repeats the last two lines for the PowerPoint (`pptx`) and PDF (`pdf`) responses.